The controller of a solar panel installer wants November 2026 on one sheet: every claude.ai project, the accounting code attached to it, and what it cost. The company is on Claude Enterprise and labels projects with a project tag whose key is `cost_code`.

One request to the Usage and Cost Analytics API covers it, using the beta breakdown by project and project tag. In the Python SDK:

```python
rows = client.beta.organization.analytics.cost.list(
    starting_at="2026-11-01T00:00:00Z",
    ending_at="2026-12-01T00:00:00Z",
    group_by=["claude_project_id", "tags.claude_project[cost_code]"],
    limit=1000,
)
```

The range opens on November 1 and closes at the start of December 1. The two `group_by` values produce a row for each project and code combination that has usage or cost. When the controller asks for December next, the developer has to update `starting_at` and `ending_at` together, because another month needs both dates changed.